Customers of a catering-quote tool sometimes get a half-written quote. The backend stops listening whenever the agent pauses, and some pauses only mean that the agent needs a price lookup or an approval from the backend.

In Claude Managed Agents (beta), the `session.status_idle` event carries a `stop_reason`. When `stop_reason.type` is `"requires_action"`, the turn is not finished and the client must keep going. Anthropic's TypeScript reference custom tool loop tracks this with a `done` flag:

```typescript
case "session.status_idle":
  done = event.stop_reason.type !== "requires_action";
  if (done) calls.clear();
  break;
case "session.status_running":
case "user.message":
case "user.define_outcome":
  done = false;
  break;
```

`calls` is the map of pending tool calls, and it is emptied only when the turn really ends. The reset matters too: a `session.status_running`, `user.message` or `user.define_outcome` event puts `done` back to false, so an earlier finished turn doesn't count as the end of a later one.